**Breakpoint placement for a shared prefix with a varying suffix**

"Shared prefix, varying suffix" describes Claude API requests that begin with the same large preamble and end differently. For this shape, the cache breakpoint is an explicit `cache_control` marker at the end of the shared portion, not at the end of the whole prompt. Automatic caching (the top-level field) would place the breakpoint after the unique tail and write bytes that are never read back.

```json
[
  {"type": "text", "text": "<shared few-shot examples>", "cache_control": {"type": "ephemeral"}},
  {"type": "text", "text": "<question unique to this request>"}
]
```